**A `null` template version right after registering**

Seeing `"setup_template_version": null` next to a status of `pending_configuration` is what to expect when a bucket has just been registered through the Claude Admin API. The feature is customer-owned storage, which belongs to the Enterprise Frontier Safeguards (EFS) beta. The value to hold on to from this response is the `id`, recognizable by its `estrg_` prefix, since the remaining setup steps call for it. All three fields belong to Anthropic's record of the bucket, an object whose `type` is `external_storage`.